**Checking every version before calling access closed**

Looking only at an agent's current configuration can leave a path to the MCP server open. Say version 1 of a support agent listed a lookup subagent and version 2 dropped it. Both need the MCP server's entry and toolset removed, and both need to be refused at the authorization server with their tokens revoked. Removing the entries makes fresh calls fail but lets a running call complete. These are the first two actions for stopping a workload authorization grant, a beta feature of self-hosted Claude Managed Agents that issues per-agent OAuth tokens.